Elena gave Claude Tag a Datadog API key through a connector, which is Claude's own credential for a tool. Now a colleague wants to let Claude reach any host from their Slack channel, and she wonders whether the key could end up at some unrelated site.

The allow-everything option is a domain entry with `*` alone as the **Domain**, covering requests through Agent Proxy. A `*` entry never carries a credential. A connector's credential still travels only to that connector's allowed websites, so the Datadog key goes nowhere new.

Two effects of an active `*` entry are worth knowing:

* Requests the entry allows, to hosts that no connector covers, go through with no credential attached.
* Requests to a federated connection's hosts can also go through with no credential.

Elena checks the second point if her organization uses federated connections.